`SELF_HOSTED_AGENT_PROXY_STRIP_HEADERS` is an environment variable of Claude Code's self-hosted Agent Proxy that removes the listed session headers from every request the proxy decrypts. One use is removing override headers such as `X-HTTP-Method-Override` or `X-Original-URL`, which some servers use as the request's method or path. Strip the override headers that the server honors when the proxy's request hook (the `request` executable that can block or answer requests) has a rule on method or path, or when a Claude Tag bundle has method or path limits. An example comma-separated value:

```
X-HTTP-Method*,X-Method-Override,X-Original-*,X-Rewrite-URL
```